A city planner has a spreadsheet of bus stop locations and wants to see them on an interactive map she can pass around to colleagues, working from a conversation with Claude. She wonders whether an add-on exists for that kind of work.

One does: Felt Maps, a plugin on the Claude marketplace at claude.com/marketplace/plugins/felt-maps. Its tagline is "Map and analyze your geospatial data." The listing describes Felt as a modern GIS platform (GIS stands for geographic information system) for creating, analyzing and sharing interactive maps. Those three verbs cover what the planner needs: making the map, studying it and handing it to others. To get it, she opens the Felt Maps page on the marketplace and selects "Add to Claude," which opens in a new tab.